To find which background session is handling a given pull request or merge request, open Claude Code agent view with `claude agents` and use the input at the bottom. When a session is already working on the request, its row gets selected and no new session starts. The text that does this is the request's URL or its number with a hash, for example `#1234`. A session can also be located by a link you gave it at the start: entering any other URL shows the session that had it in its first prompt. Agent view is in research preview.